A litigation team that wants court dockets monitored across its active portfolio can get the same agent in two forms from Anthropic's anthropics/claude-for-legal repository on GitHub. One form sits in the litigation-legal plugin for Claude Code. The other is a Claude Managed Agent cookbook, deployed through `POST /v1/agents`, which needs adaptation before it can work in production and is offered only as a starting point. Both forms carry the name `docket-watcher`.